After a rough release of a school scheduling app, the tech lead wants the team to look back honestly and agree on changes, but he has never run such a conversation. The stakeholder-update skill in Anthropic's product-management plugin describes it as a retrospective, a meeting to reflect on what went well, what did not and what to change.

It lays out five steps. He sets the stage by reminding the team of the goal and creating psychological safety, since people must feel safe to be honest. He gathers data on what went well, what did not go well and what was confusing. The group generates insights by identifying patterns and root causes. It then decides actions, picking 1-3 specific improvements to try next sprint. He closes by thanking people for honest feedback.